**Q: Research Desk workshop: provisioning dies at the skill step. Fix?**

Check the naming. In Anthropic's Research Desk workshop (`research-desk` in `anthropics/cwc-workshops`), provisioning uploads a Skill, the analysts' manual for pulling SEC data, from `skills/edgartools/SKILL.md`. The upload folder name must match the `name` in that file's frontmatter, which is `edgartools-sec-data`. The frontmatter also needs a lowercase hyphenated `name` and a non-empty `description`.

The same folder rule appears in the workshop's command for publishing a new skill version, where the folder is set in `filename`:

```bash
curl -sS -X POST "https://api.anthropic.com/v1/skills/$(jq -r .skill_id desk.json)/versions" \
  -H "x-api-key: $ANTHROPIC_API_KEY" \
  -H "anthropic-version: 2023-06-01" \
  -H "anthropic-beta: skills-2025-10-02" \
  -F "files[]=@skills/edgartools/SKILL.md;filename=edgartools-sec-data/SKILL.md"
```